**Q: Leads come at us from Angi, CallRail, Facebook ads, all over, and by the time someone copies them into Housecall Pro it's been ages. What does the Zapier for Home Services plugin do with new leads?**

The part of the plugin that handles this is `new-lead-intake`. As the Claude marketplace listing for Zapier for Home Services describes it, the component does three things. It captures new home service leads through Zapier from Yelp, Angi, Thumbtack, CallRail and Facebook Lead Ads. It adds those leads to Jobber, Housecall Pro or ServiceTitan. It also texts the leads back fast. Angi, CallRail and Facebook Lead Ads are all named lead sources, and Housecall Pro is a named destination.